Priya runs desktop engineering at a logistics firm. A developer shows her a Claude Code plugin that changes how tool calls behave, and she asks whether it runs in some isolated box where it can't touch the developer's laptop.

It doesn't. That plugin contains a mod, which in Claude Code means a plugin that runs code inside Claude Code itself. A mod runs with the permissions of the user who installed it, and mods aren't sandboxed. Priya also can't assume the feature is dormant until someone enables it: mods are on by default in Claude Code v2.1.286 and later. On any machine at that version or newer, a mod should be treated like other code that runs under the developer's account, and managed settings are where she controls it.